`${CLAUDE_PLUGIN_ROOT}` is how a hook in a Claude Code plugin points to a script bundled with the plugin. This `hooks/hooks.json` runs `scripts/format.sh` after Claude writes or edits a file:

```json
{
  "hooks": {
    "PostToolUse": [
      {
        "matcher": "Write|Edit",
        "hooks": [
          {
            "type": "command",
            "command": "\"${CLAUDE_PLUGIN_ROOT}/scripts/format.sh\""
          }
        ]
      }
    ]
  }
}
```

Because the hook locates the script through that path, the folder name `scripts/` is only a convention.